An integration using a key scoped to a single linked organization sees per-organization copies of sign-ins and sign-outs in the Compliance API Activity Feed, but not the activities that belong to a member's account, for example `account_deleted`. A standalone organization without a parent gets none of these account-level entries either. Retrieving them takes a key for the parent organization.